A stalled loop, in eval hill-climbing of a Claude-powered app (rounds of changing the app and rescoring it on a fixed eval), is one where no single failure behavior costs enough score to clear the noise floor, the chance variation in the metric. The response is to run the failure categorization immediately. Inflating the change to make it look big enough is the wrong move. The status message for that round also offers the user more reps or more cases.